A marina's berth-reservation system needs occasional changes to its database, and the steps must happen in one exact order. The developer's note to Claude describes the goal and leaves the command open.

An Agent Skill on Claude Platform should use low freedom here. Low freedom means a specific script with few or no parameters, backed by specific guardrails and exact instructions. It fits when operations are fragile and error-prone, when consistency is critical, or when a specific sequence must be followed. A migration has only one safe way forward, so the Skill states the command and forbids variation:

````markdown
## Database migration

Run exactly this script:

```bash
python scripts/migrate.py --verify --backup
```

Do not modify the command or add additional flags.
````

The closing sentence is the guardrail, and the opening sentence marks the script as exact.